**Q: Are headers that a tool defines for itself optional extras, or do they get checked like `Mcp-Method`?**

They get the same checks. In SEP-2243, an MCP proposal created 2026-02-04 for the Streamable HTTP transport, a tool's `inputSchema` can mark a property with `x-mcp-header` to mirror it into a custom header:

```json
"priority": {
  "type": "string",
  "description": "Request priority: low, normal, or high",
  "x-mcp-header": "Priority"
}
```

Custom headers follow the same validation rules as standard headers. When a value is provided for the parameter, the client MUST include the header, here `Mcp-Param-Priority: high` for an argument of `"priority": "high"`, and the server MUST validate that the header matches the body. SEP-2243 is Final and serves as a historical record, while the current MCP specification is authoritative.